Black Duck Security Scanner provides two tools, according to its listing in the Claude marketplace:

- `run_changes_security_scan`
- `run_security_scan`

The plugin offers AI-powered security vulnerability scanning via Black Duck Signal and can cover git changes, individual files or full projects. Source content that it scans is transmitted to Black Duck's remote analysis endpoint for processing.